**Code review: an alert that fires on every cache diagnostics result (Python SDK)**

The change under review monitors a conversation with `claude-opus-5-6` on the Claude API. Each request sends `diagnostics={"previous_message_id": prev_id}`, which asks cache diagnostics to compare it with the prior request. The submitted check was:

```python
if response.diagnostics is not None:
    print("Prompt changed, cache broken")
```

**Comment 1: non-null does not mean changed.** Diagnostics is best-effort. It never blocks or fails the request, and when it has no answer it says so. A `cache_miss_reason` of `null` means the comparison had not finished, so look at the next turn. A `type` of `unavailable` or `previous_message_not_found` means no comparison was produced. None of these three can be interpreted against cache usage.

**Comment 2: long chats can hit the comparison horizon.** When a conversation is very long and its only change lies deep in `messages`, the answer may be `unavailable` with no exact location.

**Comment 3: filter on the `*_changed` types.**

```python
CHANGED = {"model_changed", "system_changed", "tools_changed", "messages_changed"}

diag = response.diagnostics
if diag is not None and diag.cache_miss_reason is not None:
    reason = diag.cache_miss_reason.type
    if reason in CHANGED:
        print(f"Request changed: {reason}")
```

**Comment 4: rank alerts by `usage.cache_read_input_tokens`.** A `*_changed` reason with few or no tokens read is the case to act on: the request differed, and `type` identifies what to correct. The same reason with many tokens read turns up rarely. It indicates a late change while an earlier `cache_control` breakpoint still matched, so file it as a low-impact fix.